**Q: How much say do I get over `/claude-api latency-optimize`? Our tech lead wants to know what's negotiable.**

Almost everything is. This latency workflow in the claude-api skill fixes only six ground rules, because they protect the result:

1. A win needs an eval showing quality held and a measured drop in the wait.
2. Comparisons happen within one run.
3. "Can't tell" and "no changes recommended" count as results.
4. A request for changes permits edits, while spending and committing each need their own yes.
5. Facts that can change come from a freshly fetched page.
6. Seconds, quality and cost are reported together.

You choose the rest: which changes to examine, how deep to go, how often to check in, what form the answer takes and when to stop.